An admin at a food-delivery startup corrects a typo in a URL path that Claude may use from Slack on the menu server. The team's comparison script, which diffs each logged event against the one before it, shows no trace of the corrected text.

This is expected with the Claude Tag Activity Feed. Comparing `ccr_agent_proxy_rule_created` and `ccr_agent_proxy_rule_updated` events that share a `rule_id` doesn't show an edit to the text of a path pattern or path prefix. Rule events never hold that text; `path_pattern_count` gives only the number of patterns. To get the current text, read the object itself: read the domain entry for its path patterns, or read the Bundle credential for its paths. A read-only credential is the exception, since its paths appear only in claude.ai. The Claude Tag API is in beta and available to Claude Enterprise organizations only.